Support articles at a small software company live in a database and have numeric IDs but no web addresses. The developer wiring them into a Claude-powered helpdesk bot is considering making up placeholder links so that answers can refer back to each article.

Made-up links aren't needed. In the Claude API, a `search_result` block packages your content for citation, and its required `source` field accepts any stable string. A URL is one option, and an internal identifier such as `kb://article-1234` is equally valid. Each citation carries the source and title that were provided, so the bot can use the returned identifier to find the original article.

```json
{
  "type": "search_result",
  "source": "kb://article-1234",
  "title": "Resetting a Password",
  "content": [{"type": "text", "text": "Open Profile and choose Reset."}],
  "citations": {"enabled": true}
}
```

The developer should pick a string that stays the same for a given article.